Claude Sonnet 4.6 has two cutoff dates. Its reliable knowledge cutoff is August 2025, meaning the date through which the model's knowledge is most extensive and reliable. Its training data cutoff is later, in January 2026. The two values are listed separately for the model and are five months apart.